Claude Opus 5.5 is more cost effective for long-running, context-heavy sessions because of three changes, according to Anthropic. The first is pricing, including cheaper cached tokens for usage billed by the token. The second is model behavior, since Opus 5.5 can need fewer turns for the same task. The third is the Claude Code harness, the software around the model, which became better at using the cache.